**Can I enable 30-day retention for just one Claude model?**

*We want to try a Claude model that requires data retention. Our workspace also calls other models. Can I turn retention on only for the new one?*

The setting belongs to the workspace, and it covers that workspace's Claude API requests to every model. To use a model that requires retention, call it from a workspace with 30-day retention enabled. Requests that the same workspace sends to other models fall under the setting too, so consider which traffic runs through that workspace before enabling it. Without the setting, a model that your legacy zero data retention (Legacy ZDR) arrangement doesn't cover returns a 400 `invalid_request_error`, or a 404 `not_found_error` for Claude Mythos models.